**Tracing a session's time and spending**

When a developer needs to find out how an agent session spent its time and money, three views serve that purpose. A minimap presents the session's timeline, a transcript arranges the session by model request, and a panel called the Inspector reports cost and other detail. As Anthropic noted in the Claude changelog on August 19, 2026, all three are found in the Console session viewer for Claude Managed Agents.